In the `/pre-meeting` skill of Anthropic's Claude for Financial Advisors plugin, a connected custodian always contributes open account alerts and scheduled transfers. Where it supplies the shared figures, it also provides accounts and AUM (assets under management), holdings, cash, gains, large flows, distribution activity and tax-loss harvesting candidates from positions with unrealized losses. The AUM figure is noted as covering the custodian's accounts only, so a partial total never reads as the household's. A custodian reports no RMD (required minimum distribution) status, which comes from the CRM or the advisor. Performance vs. benchmark and drift read "— pending [portfolio platform]" when no portfolio platform is connected.